# Troubleshooting: what `GET /v1/models` tells you about a Claude for Outlook failure

**Applies to:** Claude for Outlook on an LLM gateway with `gateway_api_format: anthropic`. `GET /v1/models` is the gateway endpoint that gives the add-in its model list. Call it with a user's token and match the result below.

**The request fails.** Repair the endpoint before anything else, because sign-in to the add-in stops with an error while it is broken.

**It succeeds, but the Outlook-supported model is missing.** Add the model's ID to the response. Naming the ID only in the `available_models` key of the manifest or bootstrap response doesn't put it in Outlook's model menu.

**It succeeds, but it can't include any Claude models.** If you can, serve Claude Opus 4.7 as `claude-opus-4-7`. For people who are already signed in, Outlook then usually sends messages to that ID, and they work with no model menu and no log-out. People who sign in later have to type the ID on the "Enter model name" screen, so give it to them.

**It can't include Claude models, and you can't serve the ID that failed.** The `model` line in the copied error details shows the ID that Outlook sent. Only when both conditions hold must a signed-in user enter a different ID, which takes a new sign-in. First confirm that the gateway serves a supported model under its exact Anthropic model ID, such as Claude Opus 5 as `claude-opus-5`. The add-in doesn't test that ID at sign-in, so a mistake surfaces only when a message fails. Warn the user that logging out deletes saved Outlook conversations, their writing style, and what Claude has learned about their writing. Then have them log out, sign in, and enter the ID.